Picking Claude API authentication for the beta `anthropics/anthropic` Terraform provider starts with who runs it. Pipelines should try a Workload Identity Federation profile, selected with `ANTHROPIC_PROFILE`. A person at a terminal should sign in using the `ant` CLI command `ant auth login`. Only after both are ruled out does an API key come into play. One warning covers keys and tokens alike: a value written into the provider block would be held in any saved plan, so neither belongs there.